To say what impressed the employer about a new hire, an offer letter can carry a short personal remark, for example "your approach to the product design challenge and your thoughtful questions about the team's roadmap". That wording is the sample given for a placeholder asking for a note that is brief, specific and warm. The placeholder sits in the opening paragraph, right after the position is offered, in the job-post-builder offer letter template of Anthropic's Small Business plugin.